# Timeline: a Zoom chatbot from installation to removal

A bot built on the Zoom Chatbot API learns what users do through webhook events, which are notifications that Zoom sends to the app's endpoint. The Zoom plugin's Team Chat skill (`build-zoom-team-chat-app`, in Anthropic's knowledge-work-plugins repository) lists five such events. Arranged over the life of one example bot, they run like this.

**1. The bot is added to an account.** Zoom sends `bot_installed`. According to the skill, this is the moment to initialize bot state.

**2. A user types a slash command or messages the bot.** Either action fires `bot_notification`, the event the skill assigns to processing commands and integrating an LLM. For a slash command, the skill's chatbot lifecycle has five stages:

- The user types a `/command`.
- The webhook receives `bot_notification`.
- The user's input is available in `payload.cmd`.
- The app processes the command.
- The app answers by calling `sendChatbotMessage()`, the skill's name for its reply helper.

**3. The user clicks a button on a card.** A click produces `interactive_message_actions`, and the handler for that event is where button actions are carried out.

**4. The user submits a form.** Submission raises a separate event, `chat_message.submit`, which the app uses to process the form data.

**5. The bot is removed.** Zoom sends `app_deauthorized`, and the skill gives cleanup as its use.

Stages 2 through 4 depend on what users do, so the order shown here is only one possible sequence. Spelling matters when writing handlers: `chat_message.submit` contains a dot, while the other four names use underscores alone.